Claude Fable 5's early testers reported single-pass implementations of systems that had previously taken days of iteration. Their reports illustrate first-shot correctness, which means getting a problem right on the initial attempt. This is one of the areas where Claude Fable 5 shows improvement compared with Claude Opus 4.8, and it concerns problems that are complex and well specified.